**`CMA_SERVER__API_KEY` versus `ANTHROPIC_API_KEY` in `.env`**

`CMA_SERVER__API_KEY` is the server API key of a self-hosted Claude Managed Agents Compose stack, a generated value that your applications send to your own server. `ANTHROPIC_API_KEY` in the same `.env` file is a different credential: a Claude API key, created in the Claude Console, that the server uses for model calls.

```bash
ANTHROPIC_API_KEY=sk-ant-...
CMA_SERVER__API_KEY=$(openssl rand -hex 32)
```

These are the two lines as they appear in the block that writes `.env`, and `sk-ant-...` is a placeholder for your real key.